**Is a self-reported tenant name good enough for picking a token?**

*Our agent container tells the back end which tenant it's running for, and the back end replies with that tenant's Linked billing access token. We set that value at launch, so it's reliable, right?*

No. Anything the sandbox sends is off limits for this decision, even a value that you originally put there. The sandbox runs code that you don't fully control, and whoever holds a customer's access token can bill that customer until it expires. Work out which customer the sandbox serves from the sandbox's own identity, such as its pod identity, and then deliver only that customer's access token. The rule applies to any agent sandbox under Linked billing, a feature of the Claude Platform OAuth beta.